**`POST /domains` in the Claude Tag API**

`POST /domains` adds a domain entry to a Claude Tag Bundle and returns the new entry. The body needs two objects: `match`, which selects requests, and `action`.

```
POST https://api.anthropic.com/v1/organizations/claude_tag/bundles/{bundle_id}/domains

{"match": {"hosts": ["example.com"]}, "action": {"type": "allow"}}
```

Using `{"type": "block"}` as the `action` creates a block entry instead of an allow entry. Send an Enterprise Admin API key and the Claude Tag API headers with the request. The Claude Tag API is in beta, and only Claude Enterprise organizations have it.